**Can someone give me a curl command for fetching a service account's workspace membership from the Claude API? And does `$ANTHROPIC_API_KEY` mean I paste my Admin API key in there?**

Here is the call to Get Service Account Workspace Member:

```bash
curl https://api.anthropic.com/v1/organizations/workspaces/$WORKSPACE_ID/service_accounts/$SERVICE_ACCOUNT_ID \
    -H 'anthropic-version: 2026-10-21' \
    -H "Authorization: Bearer $ANTHROPIC_API_KEY"
```

Set `$WORKSPACE_ID` and `$SERVICE_ACCOUNT_ID` to the IDs you are checking. As for the variable name, don't let it mislead you: this endpoint does not accept Admin API keys. The bearer value has to be an OAuth access token with the `org:admin` scope, which you can get from `ant auth login --scope org:admin` or from a workload identity federation rule.